An AI trial in one customer support team at a travel company went well, and the vice president who sponsored it is now fielding requests from five other departments. She doesn't want each group to improvise its own version.

Her situation matches "Scale impact," the third and final step of the approach in Anthropic's Enterprise AI Transformation Guide. After organizations lay the foundation and launch a pilot, successful pilots scale across the business. The guide names two means of doing so: structured rollout programs and centers of excellence.

Following this step, the vice president would extend the support team's pilot to the other departments through a structured rollout program, and the company would use a center of excellence as the second route. The step applies to pilots that succeeded, which hers did.